The Lusha plugin for Claude lists 24 tools in the Claude marketplace. Its search and prospecting tools include these eleven:

```
contacts_search
companies_search
prospecting_contact_search
prospecting_contact_enrich
prospecting_contact_filters
prospecting_company_search
prospecting_company_enrich
prospecting_company_filters
decision_makers_search
lookalike_companies
lookalike_contacts
```

The six names that begin with `prospecting_` divide evenly between contacts and companies, and each of those two groups has a search, an enrich and a filters tool.